End users of a Claude-based application can do more, and so can its developers, when services and tools hosted elsewhere become reachable remotely. On the Claude API, that remote access travels over the MCP protocol and is supplied by servers that companies have deployed. Developers reach those servers with the Anthropic MCP connector API, and they should connect only to trusted ones after checking security practices and terms. The servers that provide this access are called remote MCP servers.